A greeting script for a hotel's lobby kiosk prints Claude's sightseeing tips on screen as they are generated. Now and then a tip is left half finished, and the fallback message never appears, because the code shows it only when the HTTP status isn't 200.

With a streaming response from the Claude API, delivered over server-sent events (SSE), an error can occur after the API has already returned 200. The usual handling by status code doesn't apply to such a failure, which arrives mid-stream as an error event.

Automatic retries don't cover it either. The SDK retries a failed request up to two times by default, but it doesn't retry an error in a stream. The kiosk code therefore has to catch errors while it reads the stream, clear the partial tip, and either send the request again or show the fallback.